When a pre-share review of a Claude Code session turns up an item that stays collapsed as a card, the safe assumption is that recipients can read the tool input and result behind it. The findings list produced by `/code-review` is one example that can remain a card in **Verbose**, the view that otherwise expands tool calls. Recipients of a shared cloud or Remote Control session have access to tool inputs and results in general, and connector widgets and artifact cards are no exception.